**Reading one agent's thread as a transcript**

To follow what a single agent did inside a Claude Managed Agents session, collect the API spans for its thread and sort them by start time. Each agent's conversation is a thread, so there is one per subagent in a multi-agent session and just one otherwise. The thread ID appears as `gen_ai.conversation.id` on the API's turn, model-request and tool spans, which makes it the attribute to group on. Don't confuse it with a `conversation_id` you assign in your own code; that one reaches SDK spans only. These OpenTelemetry spans are a beta feature of the Claude API.